`/wasted-spend` is a command in the Adspirer Social Ads plugin for Claude that finds Meta and TikTok ad spend that is not converting. The listing's examples of where that spend may sit are campaigns, ad sets, placements and tired creatives. The command proposes fixes, and those fixes are applied only after the user approves.